An on-call engineer inherits an intrusion-alert ranking service whose handover note says, "We already run the newest Mythos." The config file contains `claude-mythos-5-1`. Before repeating the claim to customers, she wants to know whether it still holds and what an upgrade would involve.

The note is out of date. The ID `claude-mythos-5-1` names Claude Mythos 5.1, an earlier release, and the current Mythos model is Claude Mythos 5.2. Anthropic publishes migration instructions covering what changes when moving from Claude Mythos 5.1 to Claude Mythos 5.2. They are easy to overlook, because they sit inside the Claude Fable 5.2 migration guide, which is where she should look.

Being the earlier release doesn't mean that Claude Mythos 5.1 has been switched off. Its status is "Active (verification required)", and its retirement comes not sooner than September 1, 2027.